**Where `computer_20251124` still works**

`computer_20251124`, the earlier computer use tool, is accepted by Claude Fable 5.2 and Claude Mythos 5.2 on exactly one platform: Amazon Bedrock. There, requests through the InvokeModel API send `computer-use-2025-11-24` in the `anthropic_beta` array of the request body. Every other platform returns a 400 error for a `tools` entry of that type. Off Bedrock, declare `computer_toolset_20260801` and update the agent loop for the toolset.